A sales coach asks for last week's call audio, but the script that fetches it is refused, even though the developer just added the missing permissions in the app's settings.

The Zoom plugin's phone reference covers this case, in which a Zoom Phone recording's `download_url` returns 401 or 403, or a request for recordings or transcripts returns `Invalid access token, does not contain scopes`. The Zoom plugin is a partner-built Claude plugin in the anthropics/knowledge-work-plugins repository. Scopes are the permissions attached to a token. The reference says to generate a fresh token from the app that owns the needed scopes and to re-authorize after any scope change. It also says to verify the token's scope set, not just the app configuration. For this developer, checking the settings page isn't enough, and the next step is to re-authorize and inspect the new token's scopes.